**Unstructured output and no error from an older Claude Code**

If a non-interactive `claude` run is given a schema and returns unstructured output without any error, check the installed version. Older releases stayed silent about an invalid schema, and they counted every schema containing the `format` keyword as invalid. That was how `--json-schema` worked in Claude Code before v2.1.205. Starting with that version, a compilation failure is reported as `Error: --json-schema is not a valid JSON Schema`, and schemas using `format` are valid.